An analytics copilot runs warehouse queries that take minutes and relies on a long cached conversation. Its developer wants Claude to keep working during those queries but fears losing cache hits.

Async tools on the Claude Messages API support prompt caching. The app answers a slow call with `status: "running"` and later sends a second `tool_result`, called a late result. That block goes at the end of `messages`, so cached content usually stays intact.

Three situations differ. Adding the wait tool, which Claude calls when it has nothing to do until a result arrives, changes `tools` and invalidates the cache. After an empty response or one that the app left out, a late result can invalidate the cache from the previous result onward. A late result sent right after a response ending at a `compaction` block can invalidate it from that call's latest result before the block onward.